Ben built a helper agent in Claude Code that drafts release notes. He connected several MCP servers to his main session, and he wants this helper to reach only a couple of those tools. So far he has written "please don't use the others" into its instructions.

Claude Code subagents have a setting for this. When creating a subagent, Ben controls which tools it can access, including specific MCP tools, through the `tools` field in the subagent configuration file. There are two ways to use the field. If he omits `tools`, the subagent inherits all tools from the main thread. If he lists individual tools as a comma-separated list, he gets more granular control. For the release-notes subagent, he fills in `tools` with just the tools that it needs.